William Bondurant, CTO of RAINN (the Rape, Abuse & Incest National Network), came up through America Online in the late nineties and early 2000s. He next worked at Amazon Web Services and then built out the AI network for Facebook. He told Anthropic that this career had already shown him the shifts from dial-up to broadband, from on-prem to virtualization to cloud, and to AI, so by the time he joined RAINN he needed no convincing to implement AI.